One normalized record in FHIR format is what a Claude user gets back after authorizing access to their health data through a particular marketplace connector. The order of steps is fixed: the user grants authorization first, and the health record is then pulled directly from its source and delivered as that single FHIR record. The connector that works this way, by the account in its Claude marketplace listing, is Flexpa.